**`is_coordinated` in project responses**

The `is_coordinated` field appears on projects returned by the Compliance API for Claude Enterprise organizations, and it names the project's kind. A value of `true` means the new projects experience, where a project is one ongoing conversation in which Claude starts a thread per task. A value of `false` means a classic project, which bundles chats. The field matters because the project endpoints mix both kinds in a single list and give them the same fields.